**Q: I run a small support team and we just installed Anthropic's customer-support plugin. I've been assuming `/kb-article` is only for writing up tickets we've closed. Is that right?**

No, a resolved ticket is only one of four situations the skill is meant for. The description of `/kb-article`, which drafts knowledge base articles in the customer-support plugin of anthropics/knowledge-work-plugins, says to use it when a ticket resolution is worth documenting for self-service, when the same question keeps coming up, when a workaround needs to be published, or when a known issue should be communicated to customers. So a recurring question about setting up webhook notifications qualifies, and so does a known issue such as dashboard charts not loading on Safari 16.